A 400 `invalid_request_error` is what the Claude API returns when a request resumes a paused turn that has a pending advisor call but leaves the advisor tool (beta) out of `tools`. The paused assistant message contains a `server_tool_use` block still waiting to be executed, and without the tool definition there is nothing for it to run against. Include the advisor tool in any request made while an advisor call is pending.